**Can someone show me what it looks like when an MCP server asks for an API key properly? And is OAuth a totally different message?**

Under the Model Context Protocol (MCP) specification version 2026-07-28, an API key is requested with URL mode elicitation, which sends the user to an external page so the key never passes through the client. The server puts this inside `InputRequiredResult.inputRequests`:

```json
{
  "method": "elicitation/create",
  "params": {
    "mode": "url",
    "url": "https://mcp.example.com/ui/set_api_key",
    "message": "Please provide your API key to continue."
  }
}
```

When the user consents, the client returns this inside `inputResponses` on the retried request, with no `content` field:

```json
{
  "action": "accept"
}
```

OAuth doesn't need a different message type. The same request shape can lead the user into an OAuth authorization flow or a payment flow, and only the `url` and `message` values change.